A profile's OAuth scope set, in Anthropic's `ant` CLI for the Claude API, is requested at login with `--scope` and then persists on the profile. Every token the profile mints carries it, and `ant auth status` reports what the active token holds. `scope` is also a config key for `ant profile set`, but an edit there changes nothing until a fresh login:

```sh
ant auth login --profile <name>
ant auth status
```